**Decision guide: which Claude Cookbook agent notebook to study**

As of September 12, 2025, the Claude Cookbook's tutorial series for the `claude_agent_sdk` Python package (called the Claude Code SDK in the series' conclusion) has three notebooks. They move from a simple research agent to multi-agent orchestration and finally to integration with outside systems. Match your need to a starting point.

**You are new to the SDK, or you need an agent that searches and reads.** Open Notebook 00, the Research Agent. It covers the fundamentals, `query()` and `ClaudeSDKClient`, along with basic use of the WebSearch and Read tools, simple agent loops and conversation management. The complete implementation is in `research_agent/`.

**You need several agents to share the work, or you need controls around them.** Notebook 01, the Chief of Staff, fits. Its topics are memory, output styles and planning mode, coordination of multiple agents through subagents, governance through hooks and custom commands, and enterprise-ready agent architectures. Look in `chief_of_staff_agent/` for the full code.

**Your agent has to reach a system beyond web search and its own filesystem.** Choose Notebook 02, the Observability Agent. It teaches integration through servers that speak MCP (Model Context Protocol, an open-source standard for AI-tool integrations), real-time monitoring and incident response, production workflow automation, and scalable agent deployment patterns. Its code sits in `observability_agent/`.

| Need | Notebook | Directory |
|---|---|---|
| SDK basics, WebSearch, Read | 00 Research Agent | `research_agent/` |
| Subagents, hooks, memory | 01 Chief of Staff | `chief_of_staff_agent/` |
| MCP servers, monitoring | 02 Observability Agent | `observability_agent/` |

The cookbook offers all three implementations as inspiration for integrations into your own production systems.